**Acceptance criteria: closing out the `v1beta1` sandbox migration**

*Scope:* self-hosted Claude Managed Agents on GKE, after its sandboxes move from the `v1alpha1` Agent Sandbox API to `v1beta1`.

**A. Any parallel upgrade is finished first.** Given that the team is partway through upgrading self-hosted Managed Agents, the upgrade's "Start the new release" part is complete. Its `helm upgrade` has been run for each sandbox chart that was neither switched nor reinstalled. Testing begins only after that.

**B. Every environment received the right fix.** Given a cluster that reached 1.37.2-gke.1325000 before the move ended and now lists only `v1beta1`, environments whose install still used `v1alpha1` had their sandbox chart reinstalled. The remaining environments ran step 6 of the move, the loop that updates owner references on `pvc,secrets,pods,services`.

**C. Refused Secret edits have an owner.** Given that an admission policy blocked the Secret patches in step 6, the loop ran with `secrets,` omitted. Someone is assigned a standing duty: when a sandbox from before the move is deleted, they also delete the Secrets whose names start with `<sandbox-name>-nonce`. Skipping this leaves that session unable to get a new sandbox.

**D. Sessions work.** A newly created session runs a command, and so does an older session. When either fails, the investigation starts in the log of the dispatcher, which gives sessions their sandbox pods:

```bash
kubectl -n cma logs deployment/cma-dispatcher
```

**E. The old version is gone.** Neither of the migration's two version checks shows `v1alpha1`.

**Release condition.** Any maintenance exclusion on the cluster is removed only when D and E both pass.